An operator of the Linear × Claude Managed Agents bridge may want to fix which Linear workspace owns it, or to let several workspaces use it, instead of leaving ownership to whichever workspace installs first. The server logs the organization ID at install time, so that value is available to the operator. Both goals are met by setting `LINEAR_ALLOWED_ORG_IDS` in `.env`.